Which platform should a team pick if it wants agent replies rendered live as the model writes them? Status gives no reason to prefer one: the Claude API, Amazon Bedrock, Claude Platform on AWS, and Claude Models on Google Cloud (Anthropic managed) all offer the capability in beta. The choice of model doesn't alter this either, since it is in beta on every model. The capability is event deltas, part of the Claude Managed Agents API.